**Q: A colleague told me batch jobs on the Claude Platform are half price and that you can still use caching on top. True?**

Both points are correct. Batch processing on the Claude Platform runs jobs that don't need an immediate answer at half price, and batch discounts stack with prompt caching, the feature that stores content reused across requests so the model doesn't reprocess it. In its August 2026 guide to cost visibility and control in Claude, Anthropic recommends moving anything that can wait to batch. Its example is an e-commerce company classifying its catalog overnight. Developers can find the batch and caching documentation at docs.claude.com.